**Do I need Zod to get structured JSON from Claude in TypeScript? I already have a plain JSON schema.**

No, Zod isn't required. Structured outputs on the Claude API make Claude's response follow a JSON schema sent with the request, and the Claude TypeScript SDK has a helper for plain schemas: `jsonSchemaOutputFormat()`, imported from `@anthropic-ai/sdk/helpers/json-schema`. Wrap your schema in it and pass the result to `client.messages.parse()` as `output_config.format`. The API's response conforms to that schema. Every object in the schema needs `additionalProperties` set to `false`.

```typescript
import { jsonSchemaOutputFormat } from "@anthropic-ai/sdk/helpers/json-schema";

const client = new Anthropic();

const response = await client.messages.parse({
  model: "claude-opus-5-6",
  max_tokens: 1024,
  messages: [
    { role: "user", content: "Extract the contact: John Smith (john@example.com)" }
  ],
  output_config: {
    format: jsonSchemaOutputFormat({
      type: "object",
      properties: {
        name: { type: "string" },
        email: { type: "string" }
      },
      required: ["name", "email"],
      additionalProperties: false
    } as const)
  }
});

console.log(response.parsed_output);
```